**Q: We're moving some Terraform-managed Claude work from AWS to Google Cloud. Does the way the provider logs in change?**

Yes. The Anthropic Terraform provider chooses its credential source from the `platform` argument:

| `platform` | Offering | Credentials |
|---|---|---|
| `"aws"` | Claude Platform on AWS | AWS credentials that sign requests |
| `"bedrock"` | Claude Managed Agents on Amazon Bedrock | AWS credentials that sign requests |
| `"google_cloud"` | Claude Models on Google Cloud (Anthropic managed) | Application Default Credentials |

For the two AWS values, the signing credentials come from the default AWS credential provider chain or from the profile named in `aws_profile`. After the move to `"google_cloud"`, you need Application Default Credentials in place, and the account behind them needs an IAM role on the Google Cloud project.